**A 70-entry list or a fetch path gets rejected**

Seventy hostnames are too many for one domain list in Claude Managed Agents (beta), where the ceiling is 64 per list. An entry such as `example.com/blog` is likewise refused for `web_fetch`, because that tool's domains cannot contain a path. The API answers format and limit violations with a 400 `invalid_request_error`. Both rules are differences from the Messages API server tools, even though domain filtering there uses identical field names: `allowed_domains` and `blocked_domains`.